**Q: I'm new to the TypeScript Claude Agent SDK. How do I declare the arguments my custom tool takes, and do I have to write a separate type for them?**

You declare them with a Zod schema, and no separate type is needed because the handler's `args` take their types from that schema. To explain a field to Claude, call `.describe()` on it, which attaches a description Claude sees.

```typescript
import { tool } from "@anthropic-ai/claude-agent-sdk";
import { z } from "zod";

const getTemperature = tool(
  "get_temperature",
  "Get the current temperature at a location",
  {
    latitude: z.number().describe("Latitude coordinate"),
    longitude: z.number().describe("Longitude coordinate")
  },
  async (args) => ({
    content: [{ type: "text", text: `${args.latitude}, ${args.longitude}` }]
  })
);
```

Here `args` is typed as `{ latitude: number; longitude: number }`.